**How to block Microsoft Purview sensitivity labels in the Microsoft 365 connector for Claude**

Label blocking is available on Claude Enterprise plans. It makes the Microsoft 365 connector check the Microsoft Purview sensitivity label on SharePoint and OneDrive files, email, and email attachments before Claude receives the content.

1. **Act as an Owner or Primary Owner.** These roles can connect a Microsoft Entra tenant and choose the labels to block.
2. **Confirm who is covered.** The block applies to everyone who connects with a work or school account from that tenant. People connecting from another tenant or with a personal account aren't covered.
3. **Expect refusals in three cases.** The connector won't read or change a file or email with a blocked label. It treats an item whose label it can't determine the same way. It also won't replace a file's content when Microsoft reports any label on the file, blocked or not.
4. **Understand where the check happens.** A SharePoint or OneDrive file's label is read before the download. If Microsoft's search results include a short excerpt of a file, the connector strips it before Claude sees it. An email or attachment is retrieved by the connector's server so the label can be read, then withheld from Claude if the label is blocked or undeterminable.
5. **Note the content that is neither checked nor blocked:**
   - file types other than Office, PDF, and MP4, such as text files, images, and archives
   - image and text attachments on email that isn't blocked
   - calendar events, Teams messages, and meeting transcripts
   - SharePoint pages and lists
   - files inside a folder that Claude moves, copies, or deletes
   - quoted text in replies
   - content Claude creates